An open-source maintainer is packaging her database assistant as a Claude Code plugin. On her own machine, the assistant's file declared its MCP server and an automatic check, and both worked. Her first testers report that neither starts.

The assistant is a subagent, a specialized helper defined in a Markdown file with YAML frontmatter. Once it loads from a plugin, Claude Code ignores its `hooks` and `mcpServers` frontmatter fields for security reasons, along with `permissionMode`.

As the plugin's author, she should move those two pieces to plugin-level files:

- Hooks go in the plugin's `hooks/hooks.json`.
- MCP servers go in the plugin's `.mcp.json`.

Their scope changes with the move. Hooks and MCP servers shipped this way apply whenever the plugin is enabled rather than only inside the subagent, so she should write them with that wider reach in mind.